**Q: I grab the first item in `response.content` and treat it as the tool call. Safe on Haiku 5.5?**

It isn't. Claude Haiku 5.5 (`claude-haiku-5-5`) may return thinking blocks before the `tool_use` block, so the first item is not guaranteed to be the tool call. A response's `content` is a list of blocks, each with a `type`, and `tool_use` is the type that carries a tool call. Read the blocks by type rather than by position. With the Anthropic Python SDK, where `response` is the result of `client.messages.create`:

```python
for block in response.content:
    if block.type == "tool_use":
        print(block.name, block.input)
```

This loop finds the tool call whether or not thinking blocks come ahead of it.